Even a mere IDE or CA suggestion can fail the checks on a change to the official C# SDK for the Claude API, because `dotnet format style` and `dotnet format analyzers` run at info severity. Alongside them runs `dotnet csharpier check .`, using a pinned csharpier version restored with `dotnet tool restore`. Contributors are told to fix findings where they can and to explain in a comment any suppression they truly need. If a local run and CI disagree, CI is authoritative. Together these checks make up lint in anthropics/anthropic-sdk-csharp, as its CLAUDE.md defines it.